**Q: How will anyone know whether the MCP Server Card effort worked? Is getting the spec approved the finish line?**

Spec approval is only one of four success criteria that the MCP Server Card Working Group sets for itself. The first is that the Core Maintainers accept the Model Context Protocol spec changes. The second is that SDK implementations are available. The remaining two concern adoption: real-world clients with reach implement the proposal, and real-world servers with reach implement it as well. An accepted specification with no SDK support, or one adopted by servers but not by clients with reach, would leave part of the list unmet.